**A support agent's customer hit "send" while an MCP lookup is outstanding**

*Claude Messages API with async tools. My next request has tool results to deliver, and the customer just added a comment. An MCP connector call from the last response hasn't produced a result. Append the comment or sit on it?*

Sit on it. As long as an MCP connector call, a server tool call, or a run of Claude's code (programmatic tool calling) remains unfinished, the `user` message is limited to `tool_result` blocks. Store the comment in your application and send only the results for now. Check each new response, and deliver the comment once one arrives with none of those three left unfinished. A response that finishes the lookup but leaves another such call unfinished doesn't qualify.